**Q: We wrote middleware to strip used-up search results out of Claude API responses, since I believed the API always returns them. Still necessary?**

A: The API gained a built-in option for this on June 11, 2026. On that date the web search tool and the web fetch tool added a parameter named `response_inclusion`, which dropped consumed result blocks from the API response. It was aimed at agentic workflows.

The parameter came with specific tool versions: `web_search_20260318` for web search and `web_fetch_20260318` for web fetch. Check that your tool definitions use those versions before you try it. Neither version required a beta header.